`x-ratelimit-remaining-tokens` and `x-ratelimit-reset-tokens` are fully supported by the OpenAI SDK compatibility layer, Anthropic's way of letting an official OpenAI SDK call the Claude API. They are two of the three token-related rate-limit headers that OpenAI code tends to read. The third, `x-ratelimit-limit-tokens`, is not returned. Its value, the token limit, appears in a header with a shorter name, `x-ratelimit-tokens`. Code that handles headers directly therefore changes one name and leaves the other two alone.